**Q: New to MCP governance here. Where does file-handling work live, and how does it relate to the Core Primitives group?**

In the Model Context Protocol (MCP) community, the File Uploads WG works on scoped file operations and filesystem-like resource semantics. It is a separate group from the Core Primitives Working Group, whose charter lists it as a related group. The link between them is the MCP roadmap, which places the File Uploads WG's work in Improved Primitives, the priority area that also names the Core Primitives group. A third group, the Progressive Disclosure WG, handles progressive discovery in that area too, while Core Primitives currently focuses on tool results.